More than one kind of Anthropic approval can come up when you attach a customer-owned bucket (External Storage) to a workspace through the Admin API in the Enterprise Frontier Safeguards beta. One is approval to use customer-owned storage, whose absence yields `grant_required`. Another is approval to switch off Anthropic Human Review, and the attach request's error tied to that one is `approval_required`.